The sample `hiring_decision.md` report in the claude-cookbooks chief of staff agent example ends its analysis for the made-up company TechStart Inc with the decision "PROCEED with STAGGERED APPROACH and MILESTONE GATES". It sets four must-have conditions, covering revenue validation, management infrastructure, financial safeguards and a retention program. Its timeline has four phases: preparation, followed by three phases that each bring one hire and carry a gate, such as revenue exceeding $550K/month for the third hire. Success metrics are split into financial ones reviewed monthly and engineering ones reviewed bi-weekly. All targets are sample data.